**Could someone take away my Claude for Education access?**

*I've started using my university's Claude for Education account for nearly everything this term, and it got me wondering. Is there anyone who can cut me off, or is the account mine to keep?*

Yes, someone can. A Primary Owner is able to remove your access to the Claude for Education account if necessary. The Primary Owner is designated by your university's organization and manages your account along with all of its associated data. Your account exists as part of the university's Claude for Education partnership, and its use is governed by the agreement between Anthropic and the university. If you want to know how your school handles access, ask your university's administrators.